A law firm's knowledge team keeps a folder of zip files named "contracts-final", "contracts-final-2" and so on, hoping to remember which build the associates had last month. The firm is a Claude Enterprise organization, so the Plugins API already keeps that history.

Each upload produces a plugin version, an immutable snapshot of the plugin's files from that one upload. Its object type is `plugin_version`, and its ID starts with `pluginver_`:

```json
{
  "type": "plugin_version",
  "id": "pluginver_01Jd5sK2nQ8wE4rT6yU1iO3p",
  "plugin_id": "plugin_01Hq3vX8kZcN2mB7pR4tY9wL"
}
```

The excerpt above omits the object's other fields. Because a version never changes, its ID always refers to the same files, and the team can record that ID in place of a file name. Changed files go up as another version. The Plugins API is available to Claude Enterprise organizations only and needs an Enterprise Admin API key.